**Incident review: 404 errors seconds after a successful thread request**

*Context.* A Python service called the Claude Messages API with message threads (beta), which keep a conversation on the server between requests. It also used async tools, whose calls finish later and are reported in a late result.

*What happened.* A continue request carrying a late result returned a 404 with the code `thread_not_found` twenty seconds after the previous request. The service handled that code only when the thread had been idle for more than 5 minutes, so it raised the error.

*Wrong assumption.* Recent use guarantees nothing: the 404 can occur on a thread that was just used. Certain threads refuse late results entirely, and this error is the only way to find out.

*Fix.* Every send of a late result now handles the error by replaying the service's own history, result included, in a new create request.

```python
# BETAS includes "message-threads-2026-08-12"; new_messages carries the late result
try:
    reply = client.beta.messages.create(
        model="claude-opus-5-6", max_tokens=16000,
        messages=new_messages,
        thread={"type": "continue", "previous_message_id": previous_id},
        betas=BETAS,
    )
except anthropic.APIStatusError as e:
    body = e.body if isinstance(e.body, dict) else {}
    code = ((body.get("error") or {}).get("details") or {}).get("error_code")
    if code != "thread_not_found":
        raise
    reply = client.beta.messages.create(
        model="claude-opus-5-6", max_tokens=16000,
        system=SYSTEM, tools=TOOLS,
        messages=history + new_messages,
        thread={"type": "create"},
        betas=BETAS,
    )
```

*Remaining risk.* One replay does not settle the matter. The new thread may expire as well, and on some threads each subsequent request with a later result hits the 404 again.

*Follow-up.* The team now measures how often slow calls outlast their thread. Where that would happen to most late results, those conversations are sent without the `thread` field.